One teammate starts a request in a Slack channel, another adds to it, and a third hands Claude a different task. All of them can watch how the work is advancing, because Claude splits tasks into steps that the channel can see. This shared way of directing Claude, open to every member of the channel, is how Claude Tag operates on Team and Enterprise accounts.